**Can I choose the permission mode up front when starting a Remote Control server, and what if I typo it?**

Pass `--permission-mode <mode>` after `remote-control` to set the permission mode that Claude Code starts with. For example, to begin in `acceptEdits`:

```bash
claude remote-control --permission-mode acceptEdits
```

The value `manual` is accepted too, as an alias for `default`, so these two commands are equivalent:

```bash
claude remote-control --permission-mode manual
claude remote-control --permission-mode default
```

A typo won't slip through unnoticed. When the mode isn't recognized, the server stops at startup and lists the valid modes, so you can correct the value and run the command again. The flag belongs to server mode, where the process waits in your terminal for connections from other devices.